**Which Claude Code automation fits the need?**

Three needs map to three Claude Code features, and an ordinary prompt sets up each one. For a task you perform often, ask for a skill: `create a /precommit skill for this project that runs the linter and tests, then drafts a commit message`. For something that should happen after every edit, ask for a hook: `write a hook that runs prettier after every edit to a .ts or .tsx file`. For direct access to an outside tool, ask for an MCP connection: `connect our error tracker via MCP so you can read its stack traces directly`.